**Q: I've got a long pile of keywords from a brainstorm and no idea how to organize them. Can SearchFit SEO sort them, and how should I format the list?**

Give them to the `/keyword-cluster` command as a comma-separated list. The SearchFit SEO plugin for Claude Code then does two things with the keywords. First it groups them by intent, meaning what a searcher is trying to accomplish. It also maps the keywords to content types, which connects your list to the kinds of content they suit. Keyword clustering is one of the plugin's 11 auto-activating skills as well, so it is available both as a skill and through this slash command.